**Which ClickUp connector tools let Claude look around a workspace?**

Three tools in the ClickUp connector for Claude are aimed at searching and viewing a ClickUp workspace:

- `clickup_search`
- `clickup_get_workspace_hierarchy`
- `clickup_get_workspace_tasks`

Going by their names, the first is for search, the second retrieves the workspace's hierarchy, and the third retrieves tasks at the workspace level. All three appear among the 24 tools in ClickUp's Claude marketplace listing. That listing also has narrower retrieval tools for a single item, such as `clickup_get_task`, `clickup_get_list` and `clickup_get_folder`.